**The webinar `jointoken` endpoints and `webinarToken`**

`/webinars/{webinarId}/jointoken/` is the Zoom Meetings API prefix for three GET endpoints that issue webinar tokens: a join token for live streaming, an archive token for local archiving and a join token for local recording. `webinarToken` is a separate operation outside that prefix, and it gets the webinar's token. The Zoom plugin in Anthropic's knowledge-work-plugins repository lists all four.

```
GET /webinars/{webinarId}/jointoken/live_streaming   webinarLiveStreamingJoinToken
GET /webinars/{webinarId}/jointoken/local_archiving  webinarLocalArchivingArchiveToken
GET /webinars/{webinarId}/jointoken/local_recording  webinarLocalRecordingJoinToken
GET /webinars/{webinarId}/token                      webinarToken
```